Stopping work for the day and throwing away stored data are different jobs in self-hosted Claude Managed Agents on Docker Compose, a development-only setup. A shutdown removes just the containers, while the database and the session-file volumes stay. That is the job of this command:

```bash
docker compose down --remove-orphans
```

Removing the database too takes one extra flag at the end:

```bash
docker compose down --remove-orphans -v
```

The second command risks erasing a different stack's data if you chose your own Compose project name and have not first exported that name in `COMPOSE_PROJECT_NAME`.